**Q: Depreciation in the initiating-coverage model: where does the number come from?**

It comes from capital spending and assumed rates. Step 3 (Model Operating Expenses) of Task 2 in the initiating-coverage skill, which ships in the equity-research plugin of Anthropic's financial-services repository, gives Claude three instructions for depreciation and amortization (D&A):

- "Link to CapEx schedule"
- "Apply depreciation rates from Assumptions"
- "Calculate annual D&A"

CapEx means capital expenditures. Claude is told to tie D&A to that schedule, take the rates from the model's Assumptions, and produce one figure per year. This fits the workflow's general formula rule that all numbers should flow from assumptions, so that changing an assumption updates the entire model.